While debugging a Rust tool server for her photography studio's booking data, Aiko wants a quick message each time a request comes in. She has been commenting her debug lines out before every test run, because leaving them in breaks the connection to Claude for Desktop.

A one-letter change lets the lines stay. Her server is a STDIO-based Model Context Protocol (MCP) server, so stdout carries its JSON-RPC messages, and other text written there corrupts them. `println!` writes to stdout, while `eprintln!` writes to stderr, which makes it the safe replacement:

```rust
// Bad (STDIO)
println!("Processing request");

// Good (STDIO)
eprintln!("Processing request"); // writes to stderr
```

For logging beyond a few quick messages, the recommended practice in a Rust MCP server is a library that writes to stderr or files, such as `tracing` or `log`, configured to avoid stdout.